**Looking for Workbench in the Claude Console?**

Developers who remember Workbench will find the tool under a different name since August 18, 2026. It displays the API response and the complete SDK request for every run, accepts all Messages API parameters, and ships with templates showing features such as web search and code execution. The stated aim was to help people understand the API and build on it. Its name is playground, at platform.claude.com/playground.